# Two Easily Confused Pairs in Managed Agents Session Threads

The threads part of the Claude API's beta sessions API contains two pairs of similar-looking names. One pair is made of endpoints for a thread's events, and the other is made of objects that report figures about a thread.

## Listing events versus streaming events

| Endpoint | Method | Path |
|---|---|---|
| List Session Thread Events | GET | `/v1/sessions/{session_id}/threads/{thread_id}/events` |
| Stream Session Thread Events | GET | `/v1/sessions/{session_id}/threads/{thread_id}/stream` |

Both endpoints use GET, and both need a session identifier (`{session_id}`) and a thread identifier (`{thread_id}`). The paths match up to the final segment, which is `events` for the list and `stream` for the stream. Although the streaming endpoint has "Events" in its name, its path does not contain that word: `stream` comes directly after the thread identifier.

## Stats versus usage

| Object | What it holds |
|---|---|
| `BetaManagedAgentsSessionThreadStats` | Timing statistics for a session thread |
| `BetaManagedAgentsSessionThreadUsage` | Cumulative token usage for a session thread across all turns |

These two Managed Agents objects share the prefix `BetaManagedAgentsSessionThread` and part ways at the suffix. The one ending in `Stats` is about time, while the one ending in `Usage` is about tokens. The usage object is cumulative, so it describes the thread's token consumption over all of its turns taken together, not that of the latest turn alone.